**What a dashed machine box means on a plant floor view**

A machine drawn in `--paper` with a dashed `--line` outline on a Claude for Manufacturing floor view is in one of three conditions: *No data*, *OEE N/A* or *mapping not confirmed*. Machines in a `--good`, `--warn` or `--critical` state instead get the soft version of that token as fill and the strong version as stroke. The floor's zones appear as `--paper-raised` rectangles or outline polygons, edged in `--line` and named in `--text-sm` `--ink` text. The plugin's artifact style guide sets these conventions for its floor schematic.